An on-call operations engineer is asked by her director what, apart from speed, would actually change if the company let AI agents take on much of the building. Anthropic's 2026 Agentic Coding Trends Report names four key differences between the traditional software development lifecycle (SDLC) and the agentic one.

First, sequential handoffs give way to fluid agent flow. Second, where a human once coded everything, the human guides and the agent executes. Third, documentation stops being an afterthought and is generated inline. Fourth, manual incident response becomes agent-assisted remediation.

That last pair touches her job most directly, and the report's wording is "agent-assisted," meaning that the agent helps with the fix. She can also tell the director that, in Anthropic's account, the traditional stages themselves remain; the four differences concern how the work moves and who performs it.